`cache_read_input_tokens` on the second request is the pass/fail signal of a cache probe, the scratch script that tests Claude API prompt caching by sending one representative request twice, byte-identical. The meter counts input tokens read from the cache. When the second response reports zero, the script exits with a non-zero status. In Python, with `second` holding the usage meters of the repeat request:

```python
import sys

if second["cache_read_input_tokens"] == 0:
    sys.exit(1)
```